**One of our self-hosted workers got killed mid-session and now there are leftover files in `/mnt/memory/`. Is that a bug?**

That is expected. In Claude Managed Agents self-hosted sandboxes, the SDK's `EnvironmentWorker` (Python, TypeScript or Go) downloads each memory store attached to a session into `/mnt/memory/<store-name>/`. The worker deletes this working copy on teardown, but a worker that gets killed leaves it behind.

The leftover files are only the local copy. The memory store itself remains hosted by Anthropic with its version history. Because the copy sits on your infrastructure, account for killed workers in your cleanup, particularly where sessions share a filesystem and isolation between them is up to you.